**`screenshot` results compared with text results**

`screenshot` is a member of the Claude API's browser use tool (`browser_toolset_20260801`) that answers with an image block. Members such as `navigate`, `read_page`, `left_click` and `type` answer with text. A `tool_result`'s `content` accepts either a string or a list of content blocks, so a Python handler can return this list, with `png_base64` holding your encoded viewport capture:

```python
[
    {
        "type": "image",
        "source": {"type": "base64", "media_type": "image/png", "data": png_base64},
    }
]
```

Navigation and tab-management results from a real executor also include a `browser_state` block.